**Moving a Claude Tag pairing to another organization**

A Claude Tag workspace pairing links a Slack workspace or Enterprise Grid to one Claude organization, and moving it begins with a disconnect. An Owner in the organization that currently holds the pairing must disconnect it first. Until that happens, Claude Tag refuses the new pairing as already connected to a different organization. After the move, changes that the previous organization's admins make in their settings no longer reach that workspace. Disconnecting a Grid-wide pairing deletes Claude-side data for every workspace it covered.